Repeated chat messages haven't worked at a furniture maker. The engineering lead keeps asking teammates to create Claude credentials inside their project workspaces, but new ones keep appearing in the default workspace.

An organization admin can enforce this with a setting. The Security page of the Claude Console (`platform.claude.com/settings/security`) has two controls for turning off API key creation:

- **Allow creating new API keys** controls the whole organization.
- **Allow creating new API keys in default workspace** controls only keys scoped to the default workspace.

The second matches the lead's goal. With it off, Developer API keys scoped to the default workspace can't be created, and keys for the project workspaces aren't affected by it. Turning off the first would stop key creation across the entire organization. If the lead isn't an organization admin, an admin has to make the change.